**Two ways to continue a pause, chosen by one setting**

How an application picks up a Claude Messages API turn that stopped with `pause_turn` depends on whether a beta is enabled. Without it, the application appends the response's `content` as an `assistant` message and resends with the same `tools`. With it, the continuation needs the paused response's resumption token, and a tokenless continuation that has the beta turned on can be rejected with a 400 error. The beta is Resumable Messages.